**Beta header for updating Google project data controls?**

Use `google-managed-data-controls-2026-09-01` as the value of `anthropic-beta`. That is the value in Anthropic's example call to Update Google-Managed Project Data Controls, the beta Claude API endpoint that turns the customer-managed encryption key control (`cmek`) and the customer-owned storage control (`storage`) on or off for a Google Cloud project.

In curl, the header line reads:

```bash
-H 'anthropic-beta: google-managed-data-controls-2026-09-01'
```

It goes on the POST to `/v1/organizations/providers/google/projects/{project_number}/data_controls`, next to the version, content type and authorization headers. The date in the beta name, `2026-09-01`, differs from the `anthropic-version` value of `2026-10-21` in the same example, so take care not to mix them up.